A reader of the report should meet the same warning at the top, in the footer and at the start of the appendix: "Analysis is AI-generated — please confirm all outputs". The header copy is a centered yellow banner using `class="ai-disclaimer"`, placed just before the cover header. The footer copy is yellow too, sits within the page-footer div and uses `class="footer-disclaimer"`. The appendix copy is its first line, before the table. These three placements, no more and no fewer, are a mandatory rule of the earnings-preview-single skill in the S&P Global plugin, under which the earnings preview is incomplete without the disclaimer.